The amateur football season is over, yet a league's website gets a freshly generated standings post every Monday. The volunteer developer removed the job's Google Cloud permissions weeks ago and cannot see why it keeps appearing.

The posts come from a scheduled deployment in Claude Managed Agents (beta), which starts sessions on a schedule. On Claude Models on Google Cloud (Anthropic managed), revoking Google Cloud access leaves such a deployment active. It has two controls of its own:

- **Pause** stops new scheduled runs while still allowing manual runs. This suits an off-season, when someone may want to trigger one final recap by hand.
- **Archive** ends the schedule permanently, which fits a league that has closed for good.

Neither action touches a session that is already running. If Monday's post is being written at that moment, the developer also sends `user.interrupt` to that session.